**Waiting for the AgentCore runtime to be ready**

The value to wait for when setting up the AWS Bedrock AgentCore runtime in a new fork is `"status": "READY"`, which the deployer checks with `make get-runtime`. Before that check comes the configuration command, `make update-runtime-env AWS_REGION=<REGION>`, and the target region should be passed on the command line every time it is run. These two commands, in that order, make up the "Runtime creation and configuration" step of the deployment checklist in LEARNINGS.md of the Long-Horizon Coding Agent demo, which Anthropic built for AWS re:Invent 2025 and has since archived.